# How to enable export and import in Claude Desktop on 3P

Export and import let a user of Claude Desktop on third-party (3P) save their data to a zip file on one device and load it on another. Both settings start off, and only after an administrator enables them can the user do the remaining steps.

**1. Review the exposure.** Look at what can leave and enter a device before changing anything. The export file has no encryption, so whoever opens it can read its contents, including passwords or API keys written in the data.

**2. Check both devices.** They need Claude Desktop 4.23118.0 or later, the same operating system (macOS, Windows or Linux) and the same organization. Update any device on an earlier version first; otherwise only sessions, their output files and project names move. For designs and slide decks, both devices need 18.19841.0 or later.

**3. Turn the settings on.** With managed configuration, give `claudeAiImport` this value, and keep any fields already set in it:

```json
{"enabled": true, "exportEnabled": true}
```

With the Enterprise Admin Console, open the **Capabilities** page and find **Claude.ai data import**. Switch on both **Enable import** and **Enable export for import on another device**. A per-group permission policy turns them on for some users instead of everyone.

**4. Brief the user.** Send the export steps. Tell the user to keep the zip file private, to carry it to the new device only in a way the organization allows, and to delete every copy once it is no longer needed. The old device keeps its data until you remove it.